**`code_execution`: languages, environment, and purpose**

`code_execution` is the Claude API server tool for running code. It supports Python and Bash, and the code runs inside a sandboxed container. Claude uses it to analyze data and to generate files. As with other server tools, execution takes place on Anthropic's infrastructure, so your application has no handler code to write for it.